Diego wrote a small watchdog that restarts a Claude Code host's process whenever it reports being disconnected. Now the process gets bounced after every brief network hiccup.

His script reacts too quickly to the `connected` field. In a Claude Code self-hosted environment (public beta on Team and Enterprise plans), the runner is the process that executes cloud sessions, and its `GET /healthz` body includes `connected` on Claude Code v2.1.347 or later. A single failed poll flips the field to `false`, and the next successful poll flips it back to `true`. One `false` reading is therefore no reason to restart a runner. Diego should remove that trigger. When he sees `false` and wants the cause, the `last_error` field in the same body explains why the last poll failed.